An office administrator at a law practice left file downloads switched off, yet a paralegal shows her a Gmail attachment that Claude saved without asking. This is expected in Claude Desktop on 3P. The key `mcpFileDownloadsEnabled` governs files that managed MCP servers offer for download, but some tools return a file inside their result instead, such as a Google Drive download or a Gmail attachment. Claude saves such a file even where the key is off, and it asks no separate question about the file.

The control for these files is the server's `toolPolicy`, the part of its entry in `managedMcpServers` that sets each tool to `allow`, `ask`, or `blocked`. The administrator finds the tool that returns the file and sets it to `ask` or to `blocked`.